**Network connection handler (Zoom Windows Meeting SDK)**

A network connection handler is an optional part of the authentication flow described in the Windows Meeting SDK guide of the Zoom plugin, a partner-built Claude plugin in Anthropic's knowledge-work-plugins repository. The guide places its registration at a specific point: after `InitSDK` has initialized the SDK, and before the app authenticates. It is needed only when the app runs behind a corporate proxy or requires SSL certificate handling. According to the guide, most apps can skip it.